**Design note: federated developer access to Claude in Amazon Bedrock**

*Context.* Our developers already sign in through a corporate identity provider. We want those identities to call Claude on Amazon Bedrock's `bedrock-mantle` endpoint, which serves the Messages API.

*Why this endpoint.* It runs on infrastructure that AWS manages, and Anthropic personnel cannot access the inference infrastructure. That property, zero operator access, allows an application to be built wholly within the AWS security boundary. We also looked at Claude Platform on AWS. That option has Anthropic as its operator and uses AWS Marketplace billing.

*Decision.* We use IAM assumed roles, the identity-federated authentication path.

*Administrator's work.* The administrator creates one IAM role scoped to our Claude models, with two policies:

- The trust policy names the identity provider. SAML, OIDC and AWS Identity Center are the options.
- The permissions policy grants `bedrock-mantle:CreateInference`, limited to the ARNs of the models we allow.

*Developer's work.* Each developer authenticates with the identity provider and assumes the role. AWS STS returns temporary credentials for signing requests. A session is capped at 12 hours.

*Models.* We plan to allow Claude Sonnet 5 and Claude Haiku 4.5. Bedrock sets access criteria per model, and both of these are open to all Amazon Bedrock customers, as are Claude Fable 5.1, Claude Fable 5, Claude Opus 4.8 and Claude Opus 4.7. Before adding any other model, we will check its criteria under Amazon Bedrock model access in the AWS console.